If you want to read working code before writing a Claude Code mod (a plugin whose event handlers, or hooks, run inside Claude Code), several of the built-in ones are public. You get each as a whole plugin, hooks module and tests included. `diff` draws the `/diff` pane, `agents-md` loads `AGENTS.md`, `sec-default` models policy enforcement, and `telemetry` models adding a namespace to the mods API. All four live in the `mods` directory of the anthropics/claude-code repository on GitHub: https://github.com/anthropics/claude-code/tree/main/mods.